**Java tools behind the Anthropic Sandbox Runtime proxy**

Anthropic Sandbox Runtime (srt) filters a sandboxed process's network traffic through proxy servers on the host. Java programs are a special case on macOS and Linux. The JVM ignores `HTTPS_PROXY` and `NO_PROXY`, chooses its proxy from the `https.proxyHost` system properties, and has no environment variable for proxy credentials, which can only be supplied through `java.net.Authenticator`. Left alone, tools such as Gradle, Maven and Bazel's gRPC remote cache would either dial the target directly and fail, or arrive at the proxy without its token and receive a 407.

srt closes this gap by injecting a small `-javaagent` through `JAVA_TOOL_OPTIONS`. That variable holds only the path of the jar, and the credential remains in `HTTPS_PROXY`. When the JVM starts, the agent does three things:

1. It sets `http[s].proxyHost`/`Port` and `http.nonProxyHosts` from the proxy environment variables.
2. It re-enables Basic auth for CONNECT tunnels.
3. It installs an Authenticator for the proxy endpoint.

Existing settings are respected. Explicit `-D` proxy properties on the JVM command line still win, and an inherited `JAVA_TOOL_OPTIONS` is preserved unless it is a denied credential env var. Two side effects follow. Every JVM prints a `Picked up JAVA_TOOL_OPTIONS: …` line to stderr, and a jlink'd runtime built without the `java.instrument` module cannot load agents, so it refuses to start under the sandbox. For such a tool, unset `JAVA_TOOL_OPTIONS` in the command.

The npm package carries the agent as `vendor/java-proxy-agent/srt-proxy-agent.jar`, with source in `vendor/java-proxy-agent-src/`. The release workflow builds it, and `npm run build:java-agent` builds it locally with JDK 17 or later. If srt does not find the jar, it leaves `JAVA_TOOL_OPTIONS` alone and JVMs behave as before. A bundler can name its own copy with `javaAgentJarPath`.